**OpenTelemetry tracing in AWS SDK package 0.8.0 (TypeScript)**

Version 0.8.0 (2026-10-14) of the AWS SDK package in Anthropic's TypeScript SDK repository added native OpenTelemetry tracing to the client. If an app registers a global tracer provider, the SDK creates spans (the units of work in a trace) with it after the upgrade, and they are exported with the rest of the app's traces. Requests also get trace context headers from the global propagator.

There are two ways to disable it. Pass this option to the client:

```ts
{ openTelemetry: false }
```

Or set this environment variable:

```sh
ANTHROPIC_OPEN_TELEMETRY=false
```